Customer name, total revenue, first invoice date and average days to pay are the QuickBooks fields, while industry, size, source and deal cycle length are the HubSpot fields; an uploaded CSV is read for any columns it happens to contain. Collecting this data for each customer with revenue attached is how the lead-finder skill in Anthropic's Small Business plugin begins its Ideal Customer Profile method, which profiles a business's best customers from those who already pay.